Customers of a white-label hotel concierge pick the model for their own property from a dropdown. One feature pushes standing updates into a running conversation, such as "the pool closes early tonight", and the developer needs to know which dropdown entries can offer it.

The feature relies on the `system.message` event in Claude Managed Agents, which appends system-level context mid-session and is gated by model. The supported models are Claude Fable 5.2, Claude Mythos 5.2, Claude Fable 5.1, Claude Mythos 5.1, Claude Fable 5, Claude Mythos 5, Claude Opus 4.8 and later, Claude Sonnet 5.5 and later, and Claude Haiku 5.5.

Claude Sonnet 5 is not supported, even though Claude Fable 5 and Claude Mythos 5 are. The check covers the agent's primary model only, and an unsupported one causes a `model_does_not_support_mid_conversation_system` validation error.